**Q: Is Extended Thinking necessary when I ask Claude to find what I've misunderstood about a topic, or can I skip it?**

You can skip it, because Extended Thinking is optional for a learning diagnostic in Claude. It does help, however. The feature gives Claude Opus 5.5 room to reason step by step before it replies. Finding a hidden misconception requires careful reasoning about how your knowledge is structured, and the added depth makes that diagnosis more precise. There is a second benefit: Claude's thinking process is visible, so you can watch how it works through the problem of locating where your understanding fails.